A university IT administrator, Greta, wants staff to sign in to the desktop app with their Microsoft accounts when they use Claude through Azure AI Foundry. The university has more than one Entra ID directory, and she needs to tell the app which one holds the relevant app registration.

Claude Desktop on 3P reads this from `inferenceFoundryTenantId`, shown as "Entra ID tenant ID". The key is a string, available since version 1.9255.0, and its value is the directory (tenant) ID of the Entra ID app registration that has the Cognitive Services scope. Greta identifies the registration with that scope and enters the ID of its directory. The registration's application ID goes in a separate key, `inferenceFoundryClientId`. Set in her MDM profile, the tenant ID needs no user approval; delivered by a bootstrap server, it may.